**Creating, editing and archiving an organization's workspaces**

To add a workspace to an organization through the Claude API beta, send `POST /v1/organizations/workspaces`, which is Create Workspace. Seeing the existing ones takes `GET /v1/organizations/workspaces`, or List Workspaces. Once a workspace's ID is known, `GET /v1/organizations/workspaces/{workspace_id}` fetches it (Get Workspace) and a `POST` to that same path changes it (Update Workspace). Archiving one has a dedicated route, `POST /v1/organizations/workspaces/{workspace_id}/archive`, which the beta reference titles Archive Workspace.